A TypeScript developer who wants a question answered by `claude-opus-5-6` and logged to the console needs one awaited call and one loop. The call supplies the model, `max_tokens: 1000` and a single user message. The loop walks the reply's content blocks and logs only the text ones. With the Anthropic TypeScript SDK (`@anthropic-ai/sdk`), the Claude API request is made by `client.messages.create`:

```typescript
import Anthropic from "@anthropic-ai/sdk";

const client = new Anthropic();
const message = await client.messages.create({
  model: "claude-opus-5-6",
  max_tokens: 1000,
  messages: [{ role: "user", content: "Name three renewable energy sources." }]
});

for (const block of message.content) {
  if (block.type === "text") console.log(block.text);
}
```